When one particular version of an Artifact is needed from Anthropic's Compliance API, the request is `GET /v1/compliance/apps/code/artifacts/{artifact_id}/versions/{version_id}`. An Artifact is a page or site from a Claude product, or a document of a built-in type like Claude Docs. That version's content is streamed back as a chunked response body, and the response carries no `Content-Length` header. This endpoint's name is Download Code Artifact Version Content.